Long-lived identity tokens fail at the exchange for Claude API access. With Anthropic's default behavior, a JWT-SVID (the SPIFFE identity token from Idira Secure Workload Access, or SWA) is turned away when its lifetime is over 3600 seconds. The fix is on the SWA side and belongs among the prerequisites for Workload Identity Federation: keep the trust domain's `jwt.token_ttl` at or below `3600`.